**Global instructions (Claude Cowork)**

Global instructions are a standing brief for Claude Cowork. The user writes them once, in Settings, and Claude references them during every session from then on. That reach includes every chat and every scheduled task, meaning a recurring run the user has set up. Because the brief is saved in Settings, it doesn't have to be typed again when a new conversation begins or when a scheduled run starts.